Subsection letters, CFR subpart references and case paragraph numbers are, according to Anthropic's marketing-claims-review skill, the citations most likely to be fabricated. Each such pinpoint citation must therefore be checked against a primary source every time, without exception. The skill, which ships in the product-legal plugin of the claude-for-legal repository, has Claude mark these model-knowledge citations with the tag `[verify-pinpoint]` so a reviewer can see them.